Stripping an agent down in Claude Managed Agents has limits. Its system prompt, description, tools, MCP servers and skills can all be removed through `POST /v1/agents/{id}`, but its `model` and `name` cannot be cleared. Leaving a field out of the request removes nothing, since omitted fields are preserved, so the removal has to be explicit:

```json
{"system": null, "tools": null, "skills": []}
```

The clearing values are `null` for `system` and `description`, and `null` or `[]` for `tools`, `mcp_servers` and `skills`.